The Opsera DevSecOps plugin, listed in the Claude plugin marketplace, works by connecting to Opsera's cloud platform. It makes that connection via MCP, the Model Context Protocol. Using the plugin requires an Opsera account, and the plugin's listing notes that a free trial is available for that account.